**Go and PHP shop here. What's the equivalent of `client.organization` for Claude's Admin API, and is there a CLI version?**

Use `client.Organization` in Go and `$client->organization` in PHP. On the command line, the `ant` CLI groups the same endpoints under `ant organization`.

The Admin API manages members, invites, workspaces and API keys, and its namespace changes only in spelling from one SDK language to the next:

| Where | Namespace |
| --- | --- |
| SDK base form, as in Python | `client.organization` |
| C#, Go | `client.Organization` |
| Java, Rust | `client.organization()` |
| PHP | `$client->organization` |
| `ant` CLI | `ant organization` |

The default client reads an Admin API key from `ANTHROPIC_API_KEY` or an access token from `ANTHROPIC_AUTH_TOKEN`.